**Batch versus fast mode pricing on Claude Fable 5.2?**

*Comparing both against standard rates. Same numbers for Claude Mythos 5.2?*

Yes, the two models are priced identically here. In USD per million tokens:

| Mode | Input | Output |
| --- | --- | --- |
| Batch processing | $4 | $20 |
| Standard | $8 | $40 |
| Fast mode | $16 | $80 |

Batch processing therefore runs at half of the standard input and output rates, while fast mode doubles them. As an example, a workload of one million input tokens plus one million output tokens comes to $24 in batch, $48 at standard rates, and $96 in fast mode, on either Claude Fable 5.2 or Claude Mythos 5.2.